**Timeline exercise: an S3 bucket fails on Claude Platform on AWS**

Consider a workspace on Claude Platform on AWS that uses Enterprise Frontier Safeguards (EFS, in beta). At noon on Monday, Anthropic can no longer write to its Amazon S3 bucket. EFS sorts bucket contents into three categories, Sealed Safety Data, Transcripts, and Safety Correspondence, and the categories differ both in who can read them and in what a write failure does. This exercise follows Sealed Safety Data: prompts, responses, and model reasoning encrypted in Anthropic's format.

**Monday afternoon.** Applications still get answers. Requests to the workspace continue during a grace period, which lasts up to 24 hours. Working traffic isn't evidence that the data is being stored. Anthropic retries the writes, but only for a limited time, and it doesn't redirect the data to Anthropic-managed storage. This is when to tell the Anthropic account team, as soon as the failure is noticed.

**Around noon on Tuesday.** Two limits arrive close together. The grace period has ended by now, so Anthropic might refuse requests. And because this platform isn't Claude Platform, Anthropic can delete data that hasn't reached the bucket as early as about a day after the request. Data from Monday noon's requests may already be subject to deletion.

**The same outage on Claude Platform.** The grace period is identical, up to 24 hours. Deletion of unwritten data comes later, about 72 hours after the request, so data from a Monday noon request would be deleted around noon on Thursday.

Deletion times count from each request, so earlier requests reach their limit first.